**`makeCleanup`, `_makeAbort` and `linkAbort`**

`makeCleanup` lives in `src/internal/request-signal.ts` of anthropics/anthropic-sdk-typescript. It builds its listener in a separate function, as `_makeAbort` does. The repository's CLAUDE.md mentions both under the common mistake "Leaking through abort listeners." In the same entry, contributors are told to link controllers with `linkAbort` and to call the cleanup function that `linkAbort` returns.